**Legacy ZDR workspaces and an Admin API attach**

A Legacy Zero Data Retention (ZDR) workspace moves to Enterprise Frontier Safeguards (EFS, in beta) when a customer-owned Google Cloud Storage bucket is attached to it through the Admin API. The attach is a workspace update that sets `inference_data_privacy.safeguards_storage` to type `external`. The move isn't always accepted. If the request fails and its `message` says the workspace can't move to your own storage, create a new workspace with the bucket already attached instead.